**Labeling a batched request and saying what it asks**

When many Claude API requests travel together in a Message Batch, each entry has to say two things: how to recognize its result afterward, and what to ask Claude. Recognition needs a label of your own choosing, which the API returns alongside the result; that label goes in `custom_id`. The question for Claude uses the fields familiar from `client.messages.create()`, including `model`, `max_tokens` and `messages`; those go in `params`. Neither part is optional. A Python SDK example, where `ticket_id` and `prompt` are strings:

```python
from anthropic.types.message_create_params import (
    MessageCreateParamsNonStreaming,
)
from anthropic.types.messages.batch_create_params import Request

Request(
    custom_id=ticket_id,  # the ID for this request
    params=MessageCreateParamsNonStreaming(  # what goes to Claude
        model="claude-opus-5-5",
        max_tokens=4096,
        messages=[{"role": "user", "content": prompt}],
    ),
)
```